**I plan to alert on `status.healthy` for our EFS bucket. If it's `true`, writes are succeeding, right?**

That assumption isn't safe. In the Admin API for Enterprise Frontier Safeguards (EFS, in beta), an External Storage is the record of your customer-owned bucket. When its status is `available` or `active`, `status.healthy` reports whether the bucket passed its latest check. A value of `false` appears in the Claude Console as **Failed last check**.

The field can stay `true` after the bucket stops working, so an alert built only on `healthy` can miss an outage. Watch for new objects under the bucket's `slab/` folder to catch one.